**Q: A few teammates asked whether they can see how much they've spent, and whether Claude warns them near their limit. Can I look up what's switched on for our org?**

Both appear in the Claude Compliance API response of `GET /v1/compliance/organizations/{organization_id}/settings`. `member_usage_dashboard_visible` ("Member analytics") reports whether members can see their own spend broken down by product, model, and skill. `member_usage_ring_enabled` ("Usage ring in the message box") reports whether members see a ring in the chat and Cowork message box when they are close to their own usage or spend limit; the ring shows how much of that limit they have used. The ring setting doesn't apply to the mobile apps, so its value tells you nothing about what teammates see there.